**Q: My understanding is that MCP servers hold no instructions at all and every bit of guidance for Claude has to go in a skill. Have I got that right?**

That is mistaken. Anthropic's December 2025 article on skills and MCP servers says that Model Context Protocol (MCP) servers may contain instructions, in the form of tool usage hints and prompts for common tasks. The benefit it cites is that tool-specific knowledge stays close to the tool. There is a condition, though: Anthropic advises that these instructions be kept generic by design. A server's instructions should cover how to use the server and its tools correctly, while guidance on using them for a given process or across several servers belongs in a skill.